CoCounsel, Thomson Reuters' AI platform for legal and tax professionals, drew praise from customers quoted in Anthropic's case study. Greg Siskind, Founder of Siskind Susser PC, said, "Outstanding... It's like having an associate lawyer ready to take on an endless number of delegated tasks and deliver it all in minutes." Colin Calvert, Partner at Fisher Phillips, expected it to become a foundational tool for his firm.